The `text_editor_code_execution_tool_result` block is a content block in Claude API beta Messages responses (`POST /v1/messages`). Its `content` takes one of four shapes: an error object, a view result, a create result or a str_replace result. The create result is marked `type: "text_editor_code_execution_create_result"` and has a boolean field named `is_file_update`.

```json
{
  "type": "text_editor_code_execution_tool_result",
  "tool_use_id": "<tool use id>",
  "content": {
    "type": "text_editor_code_execution_create_result",
    "is_file_update": false
  }
}
```